Every Monday, a team lead at a meal-delivery startup opens several saved searches one after another to see how the ordering service is doing. He would like a single screen showing those results together with the team's reliability targets.

In Honeycomb, such a screen is called a board, its word for a dashboard. The Honeycomb plugin from the Claude plugin marketplace has a skill for it, `create-honeycomb-board`, which designs and creates a Honeycomb board with queries and SLOs. Both parts of his wish are covered: the queries supply the results and the SLOs stand for the targets.

To reach the skill, he phrases his request to Claude using one of its listed trigger phrases. These include "make a board", "build a dashboard", "create a Honeycomb board" and "make a dashboard in Honeycomb".